**Matching a task to a tool in SAPUI5 MCP Server**

A developer who builds SAPUI5 or OpenUI5 apps can find a plugin for that work in the Claude marketplace. It is called SAPUI5 MCP Server, and its listing sums up its purpose in one sentence: "Create and validate apps, access API docs, and get development guidelines." The plugin is an MCP server that comes with ten tools, each a named function. The table sorts them by what their names refer to, using the purposes in that sentence as headings where a name fits one.

| Purpose | Tools whose names match |
|---|---|
| Creating | `create_ui5_app`, `create_integration_card` |
| Validating and linting | `run_manifest_validation`, `run_ui5_linter` |
| Accessing API docs | `get_api_reference` |
| Getting development guidelines | `get_guidelines`, `get_integration_cards_guidelines`, `get_typescript_conversion_guidelines` |
| Project and version information | `get_project_info`, `get_version_info` |

Read by name, the choices are direct. For a new app the matching tool is `create_ui5_app`, and for a new integration card it is `create_integration_card`. A question about the API points to `get_api_reference`. Someone who wants guidance has three options, depending on whether the topic is general development, integration cards, or conversion to TypeScript. Checks are split between a linter tool and a manifest validation tool. The last row holds the two tools whose names end in `info`, one for the project and one for the version, which bring the total in SAPUI5 MCP Server to ten.